Zoom for Government (ZFG) has its own Marketplace at marketplace.zoomgov.com, where government applications apply for SDK credentials for the Zoom Meeting SDK for Web. The Zoom plugin's web reference in Anthropic's knowledge-work-plugins repository gives two options for setting up the SDK for ZFG. Option 1 uses a ZFG-specific npm package, and Option 2 configures ZFG endpoints, with separate settings for Client View and Component View.